A release tester has seen the ordinary case work in Anthropic's computer use demo and asks which awkward combinations are worth trying before signing off on a change.

The `verify` skill in the `computer-use-demo` directory of the claude-quickstarts repository names three useful probes, meaning targeted checks against the running Streamlit app:

1. Pair an older model with a newer tool version. The expected result is a clean 400 in the error box, not a crash.
2. Toggle Thinking to Off before the first message.
3. Switch models mid-session.

The skill's `drive.py` script helps with the first two. It takes the model and tool version as arguments, and `THINKING=Off` clicks that radio button before the prompt is sent. Any error box appears with its traceback in `out/chat.txt`, where the tester can look for the 400.